Claude Sonnet 5 has no support for mid-conversation system messages, the `role: "system"` entries that some Claude models accept inside the `messages[]` array of a Claude API request. Operator instructions for this model go in the top-level `system` field. The limit is specific to that version, since Claude Sonnet 5.5 and Claude Sonnet 5.6 do take such messages on supporting platforms. Keep in mind that editing top-level `system` during a conversation causes the cached history to be processed again without the prompt cache.

```json
"system": [{"type": "text", "text": "<stable core>", "cache_control": {"type": "ephemeral"}}]
```